**Can Claude check whether a doctor in the US is actually in the national provider database?**

Yes, through the NPI Registry connector. It gives Claude access to the National Plan and Provider Enumeration System (NPPES), which the Centers for Medicare & Medicaid Services (CMS) runs. With the connector, Claude can validate a National Provider Identifier (NPI), look up the record behind an NPI, and search for United States healthcare providers. The integration relies on Claude's ability to use remote connectors. Keep in mind that appearing in NPPES is not proof of a license. CMS warns that issuing an NPI does not ensure that a provider is licensed or credentialed, so confirm an active license with the state licensing board.